**Q: Migrated Claude Desktop to Claude Enterprise. Code sessions still go through our Claude apps gateway. Why?**

Changing Claude Desktop's configuration doesn't by itself take Code off the gateway. In an organization that uses a Claude apps gateway, Code in Claude Enterprise can go on using it in three situations:

1. Claude Code's managed settings, which are separate from Claude Desktop's configuration, set `forceLoginMethod` to `"gateway"`.
2. Those managed settings set `forceLoginGatewayUrl`.
3. The computer has no Claude Code managed settings at all, and the user signed in to the Claude apps gateway in Claude Code.

The third case is easy to miss, since no policy key points to the gateway. Check the affected computer for both keys first. If it has no Claude Code managed settings, find out whether the user signed in to the gateway in Claude Code.